`ALLOW_ENVIRONMENT_KEY_IN_SANDBOX` is the switch in `wrangler.toml` that lets the claude-quickstarts Cloudflare Containers demo start containers holding the environment key. Until it is set, the Worker force-stops and refuses every work item, so the demo fails closed.

```toml
ALLOW_ENVIRONMENT_KEY_IN_SANDBOX = "true"
```

The sibling provider demos use the same switch for their fallback. With it turned on, the Worker logs a warning each time it starts a container.